A chat application that resends the same tool definitions, system prompt and earlier messages on each turn can lower its latency and cost on Claude Platform on AWS by caching that content. The developer may pick a cache lifetime (TTL) of 5 minutes or 1 hour, and automatic caching is offered too. The feature is prompt caching, and all of its capabilities are available on the platform.